A coffee roaster's engineer inspects a homemade root intended for Claude's access to the roast-batch tools. The certificate declares that it may act as an authority, so the engineer ticks that box and moves on. The extension carrying the declaration, however, is not flagged as critical.

Half of the requirement is still unmet. When you bring your own certificate authority (CA) to an MCP tunnel in Claude Enterprise, its `BasicConstraints` extension has two conditions: the value is `CA:TRUE`, and the extension is marked critical. The right value without the critical marking does not satisfy the rule.

The engineer regenerates the root with both settings and inspects the result again. Uploading it is no substitute for that inspection, since a successful upload doesn't prove that a CA meets every requirement. The rule holds under both certificate options.